**`json_decode($textBlock->text, associative: true)` on a Claude reply**

This call converts the answer to a raw-schema structured outputs request into a PHP array. In the Claude PHP SDK the answer arrives as JSON text in the `text` property of an `\Anthropic\Messages\TextBlock`, one of the blocks in `$message->content`. Decoded values keep their types, so a string property and a boolean property come out as a PHP string and a PHP bool.

```php
$contact = json_decode($textBlock->text, associative: true);
var_dump($contact);
// ["plan_interest"]=>  string(10) "Enterprise"
// ["demo_requested"]=> bool(true)
```

The comments show two of the four entries from a contact-extraction request to Claude Opus 5.6.